`KeyError: 'reason'` is all the log shows when a wine-pairing app's notifier reads a fresh investigation request from Anthropic. The same notifier never looks at whether Anthropic has already acted.

Both gaps concern Safety Case files in Enterprise Frontier Safeguards (beta) on Claude Platform. `status.reason` appears only in a file whose `status.type` is `closed`, and even there it's `null` if Anthropic gave no reason. An open file has just `"status": { "type": "open" }`. Separately, `enforcement_action` is either `null` or an object whose `type` names an action that Anthropic took before sending the case. Any value other than `null` should raise an alert.

In Python, with `case` as the parsed file and `alert` as the team's own function:

```python
reason = case["status"].get("reason")  # absent while open
if case["enforcement_action"] is not None:
    alert(case["id"], case["enforcement_action"]["type"])
```